After a real-estate listings team pointed its agent at a different model, one request began failing: the call that passes new neighborhood pricing notes into a session midway. Ordinary user messages still go through. The error reads `model_does_not_support_mid_conversation_system`.

The failing call sends a `system.message` event, which in Claude Managed Agents (beta) appends privileged system-level context during a session. Not every model accepts this. When the agent's primary model does not support mid-conversation system injection, the API rejects the event with that validation error.

The cause is the model on the agent, so the team should check whether that model supports mid-conversation system messages on Managed Agents and choose one that does. Only the primary model matters for this check. Subagent models are not examined, because a `system.message` lands on the primary thread only.